**How can I test that my proxy isn't invalidating Claude's thinking before real users hit it?**

Set `prefix_mismatch_behavior` to `"error"` in your test requests. That value gives the prefix check error on every Claude model with preserved thinking, so a bad rewrite shows up whichever of those models you test against. The prefix check is the Claude API's test for changes to the system prompt, tools, or earlier messages that invalidate later thinking.

Run conversations of several turns through your library, proxy, or gateway with that setting on. One case worth including is a conversation with a `role: "system"` message inside `messages`, since moving it into the top-level `system` field invalidates the thinking already there.